One saved note in a garden centre's Bedrock agent setup still describes last spring's opening hours. Omar, the freelancer who looks after the shop's Go backend, wants that one note gone while the collection around it stays.

He needs the Anthropic Go SDK's beta method `client.Beta.Bedrock.MemoryStores.Memories.Delete`. It deletes a memory, which is a single entry in a Bedrock memory store, and it takes that memory's ID:

```go
// params is an anthropic.BetaBedrockMemoryStoreMemoryDeleteParams
deleted, err := client.Beta.Bedrock.MemoryStores.Memories.Delete(ctx, memoryID, params)
```

The request is `DELETE /v1/memory_stores/{memory_store_id}/memories/{memory_id}`, and the return values are `(*anthropic.BetaManagedAgentsDeletedMemory, error)`. Omar should not confuse it with `client.Beta.Bedrock.MemoryStores.Delete`, one level up, which takes a `memoryStoreID` and sends `DELETE /v1/memory_stores/{memory_store_id}` for the store itself.